Latency drops under programmatic tool calling because the model is not re-sampled between tool calls that belong to one code execution. The feature, offered on the Claude API for models including Claude Opus 5.5, has Claude write a script that invokes your tools from a code execution container (`code_execution_20260120` or later). Strictly sequential workflows, where Claude must reason over each result before making the next call, are a weak fit, since the script cannot skip that model round trip.